Your program calls the Claude Platform Admin API to set up customer-owned storage on Google Cloud Storage, an Enterprise Frontier Safeguards beta feature, and the API refuses the request. What happens next depends on the Anthropic SDK. In Rust, the body is missing from the error's text, and the API error's `error_code()` method is what you call. In Python, TypeScript, C#, Go, Java, PHP and Ruby, the call fails with an error whose text contains the complete response body, so search it for `error.details.error_code`.